**Code review: a Go cleanup job migrating off `skills-2025-10-02`**

The change under review updates a Go job that deletes custom Agent Skills through the Skills API. It upgrades the Claude Go SDK to 1.68.0 and leaves its calls on `client.Beta.Skills`. The author describes it as a dependency bump.

**Comment 1: the upgrade is a migration.** From Go SDK 1.68.0, `client.Beta.Skills` no longer sends the `skills-2025-10-02` header, so the job now gets non-beta behavior. Switching the calls to `client.Skills` is the standard first migration step and makes that intent visible.

**Comment 2: the delete safeguard is gone (blocking).** The job tries to delete every candidate Skill and treats a 400 error as "still has versions, skip it." That refusal was beta behavior. With no header, `DELETE /v1/skills/{skill_id}` removes the Skill and each of its versions in a single call. Staying on `client.Beta.Skills` gives no protection, because both namespaces delete this way after migration. Please add an explicit check before the delete.

**Comment 3: empty Skills will be missing from the list.** The old job deleted versions one by one, so some Skills lost all of their versions under the beta. These have no current version to return. They are left out of list responses, and `GET /v1/skills/{skill_id}` answers with a 400 error, until someone uploads a version. Deleting them still works, so take their IDs from our own records.

**Comment 4: beta names.** If the job later needs a Skills feature that is in beta, pass its name through `Betas` on the beta namespace. The equivalent is `betas` in the general SDK spelling, `Betas` in C#, `.addBeta()` in Java, and `.add_beta()` in Rust.